**`cma-values.yaml` edits in step 2**

`cma-values.yaml` is the sandbox values file of a self-hosted Claude Managed Agents environment. Step 2 of the move from Agent Sandbox `v1alpha1` to `v1beta1` on GKE edits this file for each environment. Remove `gke.sandboxAPIVersion` if you set it, and check that any `image.tag` or `image.references` matches the release that your server runs.